The head of a sales team keeps hearing that agents are everywhere, yet nearly every example she finds involves writing code. She wonders whether her impression is skewed or whether other kinds of work really lag behind.

Anthropic has data on this, cited in its December 14, 2026 article "Don't let infrastructure slow down your agent build." Earlier in 2026, Anthropic analyzed nearly a million tool calls made by agents on its public API. A tool call is an agent's request to use one of the tools it has been given.

Almost half of those calls were for software engineering. Finance, sales and customer service each accounted for only a few percent. The article presents this split as a reflection of the infrastructure problem it describes. Her impression matches the analysis, which measured tool calls on Anthropic's public API at that time.